The web gateway at a car-rental company decrypts and examines all outgoing HTTPS. A developer wiring Claude to the fleet-availability tools would rather let that one integration's long-running connections pass untouched, while laptops and other servers stay monitored.

MCP tunnels in Claude Enterprise support this as one of two choices for a TLS-intercepting forward proxy: exempt the tunnel client (`tunnel-client`). The network team excludes these hostnames from interception:

```
elm.relay.anthropic.com
maple.relay.anthropic.com
```

Scope matters. The exemption should apply only to the tunnel stack's egress addresses, the addresses that its traffic leaves from. Limited that way, inspection and Tenant Restrictions (Claude's network-level access control) still cover other machines. The developer therefore gives the network team both the two hostnames and the stack's egress addresses, and asks for a rule that matches them together.